**How does Claude know which call my output belongs to?**

*Total beginner here. My function returned "15 degrees" and I'm unsure how to wrap it or how to flag a failure.*

The link is an ID. In the Claude API you wrap the output in a block whose `type` is `tool_result`, and you set its `tool_use_id` to the `id` of the `tool_use` block (Claude's tool call) that you are answering. The block travels in a `user` message:

```json
{
  "role": "user",
  "content": [
    {
      "type": "tool_result",
      "tool_use_id": "toolu_01A09q90qw90lq917835lq9",
      "content": "15 degrees"
    }
  ]
}
```

Two fields are optional. `content` carries what the tool produced, and `is_error` is set to `true` when the tool failed or when the call itself was invalid.